A consultancy delivers one contract-drafting agent to two clients, the first on Claude Platform on AWS and the second on Microsoft Foundry (hosted on Azure). Both want a line of text that updates as the agent works through its tools, and the consultancy prefers a single model.

Progress updates, Claude's short notes between tool calls, supply that line. They are a Messages API beta, shown with `thinking.display` set to `"updates"` and the `thinking-display-updates-2026-08-18` beta, and model coverage differs by platform.

Claude Platform on AWS supports Claude Fable 5.2, Claude Fable 5.1, Claude Fable 5, Claude Opus 5.6, Claude Opus 5.5, Claude Sonnet 5.6 and Claude Sonnet 5.5; no Mythos model is included. Microsoft Foundry (hosted on Azure) supports just Claude Opus 5.5, Claude Sonnet 5.6 and Claude Sonnet 5.5. Those three appear on both lists, so any of them serves both clients.